Someone who missed a meeting of the MCP Security Interest Group, the Model Context Protocol community group that triages MCP-specific security topics, can catch up by reading the notes on GitHub. They are published in the Discussions area of the modelcontextprotocol/modelcontextprotocol repository, under the category named "Meeting Notes - Security IG".